**Status says completed, but one warehouse is absent**

A stocktake reconciliation for a furniture rental firm ended `completed`, yet the report covered eleven of twelve warehouses. The developer had treated that status as proof that everything succeeded.

The job was a workflow run in Claude Managed Agents (beta, header `managed-agents-2026-04-01`), where a program written by the agent runs many agents. When one of them fails, the server usually runs it once more, on a new thread, while the run's other agents keep working. If it fails again, the program can handle the failure or let it end the run. A program that handles the failure can still finish the run as `completed`. To surface gaps like the missing warehouse, tell the agent that the session runs to report what failed, for example: "List any warehouse whose check failed."